Batch requests to Claude Opus 5.6 should each be limited to 128,000 output tokens. The limit applies to every individual request. Check it when migrating from Claude Opus 5.5, Claude Opus 5, Claude Opus 4.8, Claude Opus 4.7, Claude Opus 4.6, Claude Sonnet 5.5, or Claude Sonnet 5, and lower any batch request that asks for more.